Nothing is kept server-side after the response when a Claude Messages API request adds a system instruction in the middle of `messages`, because this is a request-shape capability that uses the standard inference path. The capability is eligible for HIPAA readiness and for zero data retention, the latter with restrictions on Covered Models. Eligibility says nothing about whether a given model works with it, as availability is limited to select Claude models. The feature's name is mid-conversation system messages.